A communications consultant tracks two things for a client: which roles rival firms are advertising and what is being said about them on social media. She asks a colleague which tools in the Crustdata plugin for Claude cover those two areas.

Crustdata lists two job tools:

```
crustdata_job_search
crustdata_job_search_live
```

It lists four social post tools:

```
crustdata_social_post_search
crustdata_social_posts_by_keyword_v2
crustdata_social_posts_v2
crustdata_get_twitter_posts
```

The job pair sits with the plugin's job postings features, which search listings by company, title, location and posting date or pull a company's live openings. The four social tools go with Crustdata's ability to search social posts, and `crustdata_get_twitter_posts` names Twitter specifically. She uses them by asking Claude.